Claude Sonnet 5's list prices underlie every cost in Anthropic's input trimming and context lifecycle measurement of August 19, 2026. Each figure averages three runs and is computed from the usage fields of the responses. For this model, cache writes were priced at $2.50 USD and cache reads at $0.20 USD per million tokens; cache read prices differ by model, so these rates should not be carried over to another one. The requests set no thinking option, leaving the model's default, and roughly 3 in 10 responses contained thinking.